**Q: Limited time this week. Prompt caching or trimming input tokens on my Claude agent, which goes first?**

Prompt caching, which reuses repeated context across requests, is the first lever to try. It has no quality cost and makes responses faster. Anthropic measured an 83% to 86% cost cut on a small triage agent, and a reduction by a factor of 4.8 to 7.2 on a research agent. Trimming still pays afterward: on that triage agent it removed a further 21% to 26% from the bill, with neutral latency. To confirm caching is engaged, look at the Claude API response's `usage`. In an agent loop, `cache_read_input_tokens` should be large next to `input_tokens` plus `cache_creation_input_tokens`.